When a write to a store's catalog throws an error, or a field returns with a value other than the one sent, the bulk update is supposed to halt there, with a report to the owner and the later batches left unrun. Each batch also gets its own account of results, naming the products under applied, skipped and failed. Anthropic gives Claude these two instructions in the catalog refresh of the `seo-ai-visibility` skill, found in the Small Business plugin.